**One key inventory for two workspaces**

A podcast hosting platform manages the encryption keys for its services in one key management service. It runs two Claude workspaces: a show-notes writer that stores safety data in the company's bucket, and a title suggester on Anthropic's default storage. The developer wonders whether both can fit that same key practice.

They can, through a customer-managed key, meaning a key the organization holds in its own key management service. Claude Platform supports one in both arrangements.

The show-notes workspace is on Enterprise Frontier Safeguards (EFS, in beta), where your own key is recommended and an Anthropic-managed key is the alternative. Either way, your team can't read the Sealed Safety Data in the bucket. The title workspace is on Anthropic-managed storage, where the customer-managed key is an Enterprise Data Controls option and can turn on Access Transparency.